**My `/status` screen in Claude Code has an "API provider" line that my coworker's doesn't. Our company uses the HIPAA configuration. Does that line matter?**

Yes. On the **Status** tab that `/status` opens, `API provider` is displayed only when the session runs through a cloud provider, such as Amazon Bedrock or Microsoft Foundry, or through a Claude apps gateway. A similar line, `Anthropic base URL`, is displayed only when `ANTHROPIC_BASE_URL` is set.

Either line means that your connection isn't eligible for the HIPAA configuration, the Claude Enterprise setting for organizations that have a Business Associate Agreement (BAA) with Anthropic. Claude Code still works on that connection, but it doesn't apply the configuration. An eligible session signs in with a Claude Enterprise account and connects directly to the Claude API.